**Maximum content size in MB** is an optional setting of a Claude API OpenTelemetry destination that limits how much content the API sends in each span. It appears in the Claude Console under **Advanced** in the **Traces** section when **Span content** is **Full content**. The Console fills in a value based on the **Provider** you select. Adjust it to match what your observability platform accepts, or leave it empty to send as much as the API allows.